**My plan: generate the Enterprise Admin API key in claude.ai today and grab the secret on Monday when we deploy. Fine?**

No, the secret won't be there on Monday. claude.ai shows the full secret of a new Enterprise Admin API key once, right after you create it. Have your secrets manager open, copy the value at that moment, and store it there. You can recognize it by the prefix `sk-ant-api01-`.

Creating the key days ahead is no problem as long as you store the secret immediately, because an Enterprise Admin API key doesn't expire. If you miss the one display, create another key and delete the unusable one on the API settings page in claude.ai (**API** under **Organization settings**).